**The first answer to each kind of call**

A vending-machine operator's Python assistant has a quick stock lookup and a slow, costly tool that reprices a whole region. The developer wants one function that produces the immediate reply to whatever Claude asks for. With async tools on the Messages API, the first `tool_result` for any call other than `wait` (the tool Claude uses to pause for a result) has one of three forms:

- `"status": "running"`, once a slow tool's work has started in the background.
- An ordinary final result, for a quick tool that ran inline.
- `"status": "failed"`, for a missing input, an unknown tool name or the tool's own exception.

```python
{"type": "tool_result", "tool_use_id": tool_use_id,
 "content": "Missing input: region", "status": "failed"}
```

Repricing is risky, so before submitting the work, the function checks the approval and the input values against the operator's own records. A block can't carry both `status` and `is_error`.